`wait_for_idle`, a tool of the Managed Agents MCP server (TypeScript) in anthropics/claude-quickstarts, waits on a backend agent's turn and reports a status. It returns `status: "idle"` only when the agent ended its turn, and `timeout` means the agent is still running. `requires_action` means it is parked on a tool approval or custom tool result the server cannot supply. `retries_exhausted` means it gave up, `budget_reached` that it hit its cap, `refusal` that its response was refused (for example by a safety classifier), and `terminated` that the session is gone. With those five, `reply` may hold a half-finished preamble.